# Internal audit findings: our EFS deployment on Claude Platform

**Scope.** The product offers Enterprise Frontier Safeguards (EFS) to end customers, meaning the businesses that buy from us. It has one promptable and one non-promptable offering. Requests are attributed through user profiles, with the ID of the applicable profile sent on every request.

**Finding 1: End-customer traffic runs in the internal organization.**
Staff experiments and customer requests currently use the same organization. All end customers have to be served from an external organization, kept separate from the one used internally. *Remedy:* create one external organization. Both offerings can live in it, so a second is not needed.

**Finding 2: Promptable requests carry the shared profile ID.**
The gateway attaches the non-promptable offering's shared profile ID to everything, including the promptable offering's requests. A promptable offering's traffic must stay off a shared profile, and having both kinds of offering in one product is no exception. A restriction or ban on the shared profile also reaches every end customer that it covers. *Remedy:* send each promptable request with the ID of a profile that belongs to that end customer.

**Finding 3: One customer changed profiles twice in three weeks.**
An end customer's user profile is meant to stay the same. When a change is needed, the limit is one change in any 30-day period. *Remedy:* add a check on the date of the last change before approving another.

**Sequencing.** Fixing Finding 2 moves promptable customers to new profiles. Plan that as a single change for each customer, and schedule the customer in Finding 3 around the 30-day limit.